**`CLAUDE_CODE_DISABLE_UNKNOWN_MODEL_WINDOW_ENFORCEMENT`**

`CLAUDE_CODE_DISABLE_UNKNOWN_MODEL_WINDOW_ENFORCEMENT` undoes an auto-compact change made in Claude Code 2.1.223 on August 6, 2026. That release changed auto-compact to keep sessions on unrecognized model IDs within the assumed context window. Setting the variable to `1` restores the earlier behavior, in which such sessions could grow past the assumed window:

```
CLAUDE_CODE_DISABLE_UNKNOWN_MODEL_WINDOW_ENFORCEMENT=1
```